Two model strings that differ by one character turn up in a code review for a used-bike marketplace, which has Claude tidy up seller listings:

```
claude-haiku-4-5-20251001
claude-haiku-4-5@20251001
```

The reviewer suspects a typo, but each string is correct for a different Claude offering on Google Cloud. For models earlier than Claude 4.6, Claude Models on Google Cloud (Anthropic managed) takes the Claude API ID unchanged, which is the first line. Claude Models on Google Cloud (Google managed) takes the Claude API ID with `@` in place of the hyphen before the snapshot date, which is the second line.

The reviewer should check which offering each call targets before changing either string. The difference disappears with newer models: Claude 4.6 and later models use their Claude API IDs on both offerings, so one string serves both.